A product manager hears that the legal team's automated review found a gap, and he asks whether the privacy policy on the company website has already been corrected. It has not, at least not by the tool. The `policy-monitor` skill, in the privacy-legal plugin of Anthropic's claude-for-legal repository, does not update the policy itself. What it does is draft suggested language and flag the decisions that need making; a human reviews and approves every change. For each gap, the report quotes the current policy, describes what is missing or inconsistent, and proposes text along with the section where it belongs. This fits the plugin's stated rule that every output is a draft for attorney review and not a legal conclusion. The product manager needs to ask the reviewing lawyer whether the wording was approved.